**Why the Claude Gateway on Cloud Run has no public address**

The anthropics/claude-code repository includes a Terraform module, at `examples/gateway/gcp/terraform`, that provisions Claude Gateway on Google Cloud Run. It belongs to a set of files offered as a working example, not as a supported production deployment. One of its inputs, `ingress`, controls which network traffic may reach the service, and its default is the internal-only setting:

```hcl
ingress = "INGRESS_TRAFFIC_INTERNAL_ONLY"
```

Under this setting the service has no public URL. It can be reached from inside the VPC (the private network the module creates) or through private-access networking that is set up separately.

The module has no public-ingress option at all. The reason lies in the client: Claude Code's `/login` rejects any gateway host that resolves to a public address. A gateway exposed publicly would therefore be unable to serve clients.

Internal-only ingress keeps certificate handling simple. The `public_url` value in `gateway.yaml`, the gateway's config file, remains the service's `run.app` URL, which carries a Google-managed certificate. An operator needs neither a load balancer nor a certificate of their own. There is a limit to this, though: internal ingress by itself does not let corporate on-prem clients reach `run.app`, and further networking has to exist before they can.

A second ingress value covers operators who want a custom internal hostname or their own TLS certificate. They set `INGRESS_TRAFFIC_INTERNAL_LOAD_BALANCER` and put their own internal Application Load Balancer in front of the service. That load balancer is outside the module's scope, so the operator must provision it.